**A customer clicked our link button twice, a week apart. We only ever request `billing:attribution`. Do I now have two connections to track?**

You still have one. In Linked billing, the Claude Platform beta that lets your OAuth app bill Claude API usage to a customer's Claude organization, the second approval was for a user profile that already had a connection. When both the connection and the new approval use `billing:attribution` alone, the code exchange hands back the connection ID that you already have, together with a new access token.

Save that new access token; the connection ID in your database remains correct. This result is specific to that scope: repeating `billing:attribution offline_access` returns `invalid_grant` instead.